macOS is a supported host for the OpenShell quickstart for Claude Managed Agents under specific conditions. The Mac must have Apple silicon and run Docker Desktop. Within Docker Desktop, host networking must be on and Enhanced Container Isolation must be off. For any other doubt about host support, the quickstart's walkthrough points to the NVIDIA OpenShell support matrix at https://docs.nvidia.com/openshell/latest/about/support-matrix.